Branding a Zoom webinar involves three items: name tags (create, update, delete), the wallpaper (upload, delete) and virtual backgrounds (upload, delete, set the default). Polls have APIs to create, update and delete them, while a webinar survey has APIs to update and delete it. These thirteen APIs are all associated with two classic OAuth scopes, `webinar:write` and `webinar:write:admin`, in the oauth skill reference of the partner-built Zoom plugin from Anthropic's knowledge-work-plugins repository.